`anthropic_beta_bedrock_memory_stores` is a data source in the Anthropic Terraform provider, which is in public beta and is installed from the source address `anthropics/anthropic`. It lists memory stores and exposes the results through `items`, a read-only Attributes List. None of its arguments is required, so an empty block is a complete configuration.

```hcl
terraform {
  required_providers {
    anthropic = {
      source = "anthropics/anthropic"
    }
  }
}

data "anthropic_beta_bedrock_memory_stores" "example" {}
```